Agents that counted on context awareness tags under Claude Haiku 4.5 won't receive them from the platform under Claude Haiku 5.5, where the tags aren't injected. If the goal is for the model to have an explicit budget while it runs an agentic loop, the developer has to provide one. The feature for doing so is task budgets, which is in beta.